The two top categories in Anthropic's May 2026 Claude Cowork sample, business process and operations and content creation and copywriting, together made up roughly half of usage. Anthropic called them overwhelmingly connective in nature. Spreadsheets, it said, pull disparate data points into a context where they can be read, compared and tracked; decks convey an idea or decision to a broader audience; and onboarding checklists help a new hire tap into institutional knowledge.